A Zoom Marketplace app that serves many customers needs somewhere to keep each customer's OAuth credentials and settings. One row per account does this in the partner-built Zoom plugin's Marketplace Publishing & ISV Guide. Each row holds an `access_token`, a `refresh_token` and a `token_expires_at` timestamp, all `NOT NULL`, along with an `installed_at` time that defaults to `NOW()` and a JSONB `settings` value that defaults to `'{}'`. Rows are identified by a unique `account_id`, which also gets an index:

```sql
CREATE INDEX idx_zoom_account ON zoom_installations(account_id);
```

The guide calls this example table `zoom_installations`.